**URL elicitations in MCP Inspector v2**

A URL elicitation is a request in which an MCP server supplies a URL to be opened. MCP Inspector v2 opens such a URL only when its scheme is `http` or `https`. Any other scheme is refused, and the Inspector shows the reason for the refusal. The restriction follows from how the Inspector treats servers under test: it connects to servers you have not vetted, so a URL that one of them sends counts as untrusted input.